A technical writer has reworded the instructions that guide the healthcare plugin's contracts skill and its reader agents. No code changed, and she asks which automated test will tell her the new wording is safe.

The contracts `verify` skill in anthropics/healthcare says there is "no cheap harness" for prose changes to SKILL.md or `agents/documents-reader-*.md`. It tells Claude to check internal consistency instead. Tool names in the prose must match what the documents server, the engine's local MCP server, returns from `tools/list`, and every referenced file path must exist.

A further step applies if her edit is a protocol change. In that case the skill says to drive at least the mechanical tool calls that the prose mandates, exactly as written.